Production behavior of Agentforce agents can be studied through session traces and Data Cloud, and Agent Health Monitoring (AHM) alerts can be managed as well. The Agentforce ADLC plugin on the Claude marketplace assigns both tasks to one skill, whose triggers include queries about STDM session data or Data Cloud trace records. That skill is `agentforce-observe`.